**Structured Outputs in the Anthropic Go SDK**

Structured outputs first entered the Anthropic Go SDK (`anthropic-sdk-go`) as a beta in version 1.18.0, released 2025-11-14. Version 1.20.0, dated 2026-01-29, added support for Structured Outputs in the Messages API. That later release also migrated where the message format is sent: it moved into `output_config`, replacing the earlier use of `output_format`.